**Finding the active tab in a `browser_state` block**

Exactly one tab is marked `active` whenever the `tabs` list of a `browser_state` block has any entries, and that mark shows which tab is active after the call. This rule is part of the Claude platform's beta Messages API. An empty `title` or `url` is allowed: these fields describe the page now showing, and a blank tab legitimately has both empty. The caller assigns each tab's identifier, `tab_id`. Each such record of an open tab is a `BetaBrowserStateTabEntry`.